**An optional version string when looking up an organization**

A Claude API request that looks up the organization tied to an API key may carry a version string such as `2026-10-21` in a header, though it isn't required to. The header list for `GET /v1/organizations/me` (Get Current Organization) has a single entry, typed as an optional string, and that entry is `anthropic-version`. The request below sends it along with the API key.

```bash
curl https://api.anthropic.com/v1/organizations/me \
    -H 'anthropic-version: 2026-10-21' \
    -H "Authorization: Bearer $ANTHROPIC_API_KEY"
```